"Why do I have to answer questions before this thing reviews anything?" asks a general counsel who only wanted a quick triage of a proposed AI use case.

The questions come from the cold-start-interview skill in the ai-governance-legal plugin, part of Anthropic's claude-for-legal repository. Its purpose is to learn how this particular team works, and it covers four things: the role the company plays in the AI supply chain, which regulations actually apply to it, its red lines for AI use cases, and what a good impact assessment looks like there.

The skill writes the answers into the plugin config, at `~/.claude/plugins/config/claude-for-legal/ai-governance-legal/CLAUDE.md`. Every other skill in the plugin reads from that same understanding, so the general counsel's answers become the shared basis for the plugin's later work.